Quizlet's listing in the Claude marketplace addresses teachers as well as students. Quizlet is a plugin that generates flashcards inside Claude, and the listing gives teachers a two-step sequence: review the generated flashcards first, then turn them into an activity. According to the listing, that activity is free, can be run in class or at home, and is made in seconds.